**Deciding what to ask a customer to approve**

Two questions settle which scopes an app requests in Claude Platform OAuth, a prerelease Beta Service that may change and might not suit production use. Should the customer's Claude organization pay for the Claude API calls that the customer directs the app to make? That permission comes from `billing:attribution`. Does the app also need a refresh token, the credential used to obtain new access tokens? Then it appends `offline_access`, which a billing connection allows only alongside `billing:attribution`.